Bundle instructions belong to a Claude Tag Bundle, the named set of access (connectors, repositories, plugins, credentials, and domains) that an organization attaches to Slack channels or workspaces. They are kept apart from the instructions that a channel or workspace has for itself. One Bundle carries one text: if Support tools is attached to a support channel and to an engineering channel, both places share the same wording. The Claude Tag API, which manages this text, is in beta and is available to Claude Enterprise organizations only.